**Q: Metrics for a recurring security scan program?**

Anthropic's AI-native SDLC playbook proposes four for scheduled codebase scans such as those run by Claude Security.

The leading indicators are the share of connected repositories that are on a schedule, and the time from a finding being reported to its patch entering the PR review gate. These are read from the scan history and the PR metadata.

The first lagging indicator sets vulnerabilities found by the scheduled scan against those found in production or by external report, using the incident tracker. The second is the trend in findings per scan on repositories that have been through several runs, which should fall as fixes and evals accumulate.